For each basic operation, Claude Code has one generic tool, as described in the Claude Academy course on Claude with Google Cloud's Vertex AI. Finding files is done with `glob`, listing them with `LS`, and searching their contents with `grep`. To read a file Claude Code uses `read`, to create one it uses `write`, and to change one it uses `edit`. Fetching a URL falls to `webfetch`, and running commands falls to `bash`. These flexible tools are meant to be combined.